Growing a team changes how many Claude API credits it receives, and the change shows up in the following cycle. The reason is timing: the amount is worked out from the plan's seats whenever a deposit happens. This behavior belongs to the pooled monthly API credits on a Claude Team plan, a single balance for all seats that cannot exceed $500.